Code may still be executing after you stop a session in self-hosted Claude Managed Agents (beta), even though its tool call already has an error result. That happens when a Python SDK worker has waited up to its total of 150 seconds and the call still hasn't finished. The worker leaves the tool running because it cannot cancel it. The limitation applies to synchronous custom tools, the ones defined with `@beta_tool`.